**Printing a workspace's limits in Python**

*What's the Anthropic Python SDK call for all the limits that apply to one workspace? Do I write the paging loop?*

Call `client.organization.workspaces.rate_limits.list` with the workspace ID and `include_inherited=True`, which adds values inherited from the organization to the workspace's overrides. Iterating the result fetches further pages for you. This Rate Limits API call needs Admin API credentials, and the default client reads the Admin API key from `ANTHROPIC_API_KEY`.

```python
import anthropic

client = anthropic.Anthropic()

rate_limits = client.organization.workspaces.rate_limits.list(
    "wrkspc_01JwQvzr7rXLA5AGx3HKfFUJ",
    include_inherited=True,
)

for entry in rate_limits:
    print(entry.group.type, entry.models)
    for limit in entry.limits:
        print(f"  {limit.type}: {limit.value} ({limit.source.type})")
```

Each entry exposes `entry.group.type`, `entry.models` and `entry.limits`. Every limit has `limit.type`, `limit.value` and `limit.source.type`, which is `workspace` for an override or `organization` for an inherited value.